**Scheduled runs that act without most approvals**

In the Claude tab of Claude Desktop on third-party (3P), a scheduled task can be set so that its runs go ahead without most approval prompts, even with no one at the device. The user turns this on per task by selecting **Skip all approvals** under **Permissions**. Despite the label, it removes most approvals rather than every one. The option requires Claude Desktop 20.3155.0 or later, and it's available only if the administrator has set `skipApprovalsEnabled` to `true`.